`targets.delete` is the Python SDK call that removes a Claude Tag Bundle, a named set of access for Claude, from one Slack channel or workspace. It deletes a Bundle target, meaning a single attachment, so Claude keeps the access through any other attachment. The returned object exposes `bundle_target_id`. The Claude Tag API is in beta for Claude Enterprise organizations only.

```python
client = anthropic.Anthropic()

deleted_target = client.beta.organization.claude_tag.bundles.targets.delete(
    "btgt_011CZkZpBv9yQd6wKhAr8MnU1CZkZwPd5fSj8tMxUr3ZcH",
    bundle_id="capp_011CZkZjLP1cWxj5EtMmdgbq",
)

print(deleted_target.bundle_target_id)
```